A Claude Code plugin that Beatriz uses for her agency's client projects comes with its own MCP server bundled inside. That server has settings to fill in, and she has been looking for the right place to enter them. Her first guess was `claude plugin configure`, the shell command in Claude Code v2.1.285 or later that shows and saves a plugin's `userConfig` options.

The settings of a bundled MCP server have two routes of their own in Claude Code. From a shell or a script, the route is the `--config` flag of `claude plugin install`. Inside a Claude Code session, the route is the `/plugin` panel, where she picks the **Configure** item.

Beatriz works interactively most days, so she opens `/plugin` and chooses **Configure**. For the full option list of the shell route, she can run `claude plugin install --help`.